**New to Claude Managed Agents. My lead agent has specialist helpers, but some subtasks need the lead's own abilities. Can it clone itself?**

Yes. Add `{"type": "self"}` to `predefined_agents` in the `subagents` block of the lead's `multiagent_20261001` config, alongside the specialists' IDs. The lead, known as the coordinator, can then spawn a copy of itself in a separate thread, for example to own one independent code change.

Here is the block in the Python SDK, set through the beta `client.beta.agents.create` call, with `reviewer` and `test_writer` created beforehand:

```python
"subagents": {"type": "enabled",
              "predefined_agents": [reviewer.id, test_writer.id, {"type": "self"}],
              "inline_agents": {"type": "disabled"}},
```

The `self` entry appears in the roster under the coordinator's own name. Mention the option in the coordinator's `description`, as in "A copy can be spawned to own one independent change."